**The `Bash|PowerShell` matcher**

`Bash|PowerShell` is the pattern to match in Claude Code hooks that inspect shell commands, such as a `PreToolUse` hook that checks a command before it runs. It covers both shell tools: `Bash` and `PowerShell`. Both are needed because on Windows, wherever the PowerShell tool is enabled, Claude treats PowerShell as the primary shell and routes shell commands through it. The two tools put the command string in the same field, `tool_input.command`.